# Decision guide: where to turn after an External Storage 400

The Claude API's beta External Storage feature lets an organization register a bucket in its own cloud account. Several of its HTTP 400 errors differ mainly in where the remedy lies, so the `error_code` tells you which path to take.

**Contact your Anthropic account team** for these two codes:

- `grant_required`: Anthropic has not approved External Storage. The missing approval can be for the organization, for the Workspace or, when the storage is bound to a user profile, for that user profile.
- `storage_capacity_reached`: Anthropic has no room for this External Storage at the moment. The error details carry a `field` string naming the request field at fault.

**Read the error's message** for these three, because it states the reason:

- `external_storage_not_available`: this Workspace can't have External Storage, and `internal` storage is the only kind accepted.
- `provider_not_allowed`: the request can't use External Storage on this cloud provider.
- `storage_not_attachable`: this particular storage can't be attached to the setting that `field` names.

**Look at what the Workspace's storage is used for** when the code is `storage_profile_still_required`. The storage in your request is bound to one user profile, while a different profile is bound either to storage the Workspace has attached or to active or draining storage it once had for safeguards data. If the Workspace uses the conflicting storage only for transcripts, detach it and the error clears. If it is safeguards storage, detaching won't help, and you should use a new Workspace.